`lessons.md` is where findings below the page tier go under the fictional example ONCALL.md policy in Anthropic's oncall-kit: they are appended to it for the morning log. For unclear cases the policy defers to CLAUDE.md rule 3, under which ambiguity resolves toward paging on the page tier and toward the log on the log tier.